**Turning reasoning on and setting its intensity**

Devon is building a scheduling helper for a veterinary clinic. He wants the model to reason through clashing appointments before it replies, and he has been typing "please think carefully" into every prompt as a workaround.

Claude Sonnet 5.5, model ID `claude-sonnet-5-5`, has request parameters for this. Its thinking is adaptive, which means the model may think or skip thinking depending on the request. Devon enables it with the `thinking` parameter and controls how hard the model thinks through `effort` inside `output_config`. In the Anthropic Python SDK:

```python
response = client.messages.create(
    model="claude-sonnet-5-5",
    max_tokens=16000,
    thinking={"type": "adaptive"},
    output_config={"effort": "high"},
    messages=[user_message],
)
```

Thinking tokens count toward `max_tokens`, so he leaves headroom there. To read a summary of the reasoning, he would add `"display": "summarized"` to `thinking`, since the default returns thinking blocks with empty text.